`CreateAgent` and `CreateSession` are independent AWS IAM permissions for Claude Managed Agents on Claude Platform on AWS. `CreateAgent` authorizes defining an agent with `POST /v1/agents`, and `CreateSession` authorizes starting a session with `POST /v1/sessions`. Each resource has its own update action as well: `UpdateAgent` for `POST /v1/agents/{id}` and `UpdateSession` for `POST /v1/sessions/{id}`. An agent's versions are read through `GET /v1/agents/{id}/versions` under `GetAgent`. The namespace is `aws-external-anthropic`.